# Lecture notes: three dials in a research-assistant app

Picture a Swift note-taking app built on Apple's Foundation Models framework with Claude for Foundation Models, a beta package for the OS 27 betas. Each request involves three separate choices.

**Dial one: where the work runs.** Suggesting a note title suits Apple's on-device model: quick, private, available offline, and sized for light jobs. Comparing long documents or looking up current material calls for Claude, with its larger context, frontier reasoning and server-side tools like web search and code execution. `LanguageModelSession` drives both, and only `model:` differs.

**Dial two: which Claude model.** A compiled-in constant such as `.opus5_5` is ready to use. An ID without a constant needs `ClaudeModel(id:capabilities:)`, because the package intentionally won't guess what an unknown ID accepts.

**Dial three: how much effort.** Claude's levels are `low`, `medium`, `high`, `xhigh` and `max`. A `ClaudeModel` states which ones its model takes, possibly none, and your setting must come from that list. Below, `claude-experimental-x` is a placeholder ID and `auth` is your credential:

```swift
let custom = ClaudeModel(
  id: "claude-experimental-x",
  capabilities: .init(samplingParams: false, effortLevels: [.low, .high])
)
// Declares only low and high, so xhigh is not a valid choice for it.
ClaudeLanguageModel(name: custom, auth: auth)

// Claude Opus 5.5, pinned to xhigh for every request.
ClaudeLanguageModel(name: .opus5_5, auth: auth, fixedEffort: .xhigh)
```

A pinned `fixedEffort:` beats the framework's per-request reasoning hints. If only an occasional request needs more than high, where the framework's named levels stop, leave effort unpinned and pass `.custom("xhigh")` or `.custom("max")` for that request. With no effort sent, the Claude API applies the model's own default, and defaults differ between models.